Keeping only the final JSON value would drop most of the answer when Claude Sonnet 5.5 is prompted, without structured outputs, to list several records one after another. The extractor should hold on to the closing group of values that are separated by nothing except line breaks, commas or spaces. A field check follows, with one retry when something expected is missing. Testing found accuracy unchanged and almost all responses usable under this last-value parsing approach, extended to the last run of values.